Nobody knows in advance how many subtitle files an agent will produce for a documentary distributor, because the count depends on the languages requested. The developer has been asking the agent to name its files in a final message and parsing that text. The Files API can report them directly.

For a Claude Managed Agents session, the List operation is `GET /v1/files?scope_id=...`, where `scope_id` identifies the session. The TypeScript SDK call passes the `managed-agents-2026-04-01` beta alongside the filter:

```ts
const outputs = await client.beta.files.list({
  scope_id: session.id,
  betas: ["managed-agents-2026-04-01"],
});
```

`session` is the object returned by `client.beta.sessions.create`. The results cover files that this session wrote to `/mnt/session/outputs/`, so the subtitles should be saved in that directory. If `scope_id` is left out, the call returns all files uploaded to the account. Each subtitle file can then be fetched with `client.beta.files.download(id)`.